A client service associate who joined an advisory firm last week has been told that Claude can compare a household's estate documents with its accounts, but nobody told him what to type. The estate-and-tax-brief skill in Anthropic's Claude for Financial Advisors plugin lists the phrases that trigger it. Three name the deliverable: "estate brief", "estate meeting brief" and "estate and tax brief". Four are built around a client, whose name goes in the brackets: "estate plan review for [client]", "check [client]'s trust funding", "are [client]'s beneficiaries up to date" and "does [client]'s estate plan match their accounts". The skill's one required input is the household name, so if he types only "estate brief", the skill tells Claude to ask for that name before doing anything else.